The customer-escalation skill in Anthropic's customer-support plugin (anthropics/knowledge-work-plugins repository) defines five escalation paths: L1 → L2, L2 → Engineering, L2 → Product, Any → Security and Any → Leadership. L1 is frontline support, and L2 is senior support or technical support specialists. The L1 → L2 path, called Support Escalation, applies when an issue requires deeper investigation, specialized product knowledge or advanced troubleshooting. The handoff should include a ticket summary, the steps already tried and customer context.